**Who publishes what about Claude on Bedrock's `bedrock-runtime` endpoint**

Two companies produce reference material for developers who run Claude on Amazon Bedrock: Anthropic and AWS. The endpoint in question here is `bedrock-runtime`, which serves Claude models through the `InvokeModel` and `Converse` APIs with AWS event-stream encoding. It is distinct from the `bedrock-mantle` endpoint, which uses the Messages API at `/anthropic/v1/messages` with SSE streaming.

On Anthropic's side, the place to read about price is "Cloud platform pricing", a part of Anthropic's documentation. It holds Anthropic's own pricing details relevant to Claude on Amazon Bedrock, and it stands alongside the pricing material from AWS.

That AWS material is split across two locations. One belongs to the AWS documentation and is called the Bedrock pricing guide; its address is https://docs.aws.amazon.com/bedrock/latest/userguide/bedrock-pricing.html. The other is the Amazon Bedrock pricing page at https://aws.amazon.com/bedrock/pricing/. A developer researching the cost of a `bedrock-runtime` workload therefore has three pricing references, two written by AWS and one by Anthropic.

AWS has also written about a specific model on its blog. The post titled "Introducing Claude Sonnet 4.5 in Amazon Bedrock" was AWS's announcement of Claude Sonnet 4.5 on the service. It is published at https://aws.amazon.com/blogs/aws/introducing-claude-sonnet-4-5-in-amazon-bedrock-anthropics-most-intelligent-model-best-for-coding-and-complex-agents/.

| Resource | Publisher | Kind |
|---|---|---|
| Amazon Bedrock pricing page | AWS | Pricing |
| Bedrock pricing guide | AWS | Pricing documentation |
| "Cloud platform pricing" | Anthropic | Pricing details |
| "Introducing Claude Sonnet 4.5 in Amazon Bedrock" | AWS | Blog post announcing the model |